**In a `claude remote-control` session, does Claude find out when a long job on my MCP server is done?**

It does as of Claude Code 2.1.361. That release, from January 6, 2027, added background MCP tasks to `claude remote-control` sessions, so Claude is told when an MCP server's task finishes. MCP is the open standard that connects Claude to outside servers, and a background MCP task is work that such a server carries out in the background. With this addition, the news that the task has finished reaches Claude in the remote-control session. Check your installed version with `claude --version` if you want to confirm that it is not older than 2.1.361.